Two teams at a property listings company share one set of Claude API keys, and a test script has just cluttered the projects that the live search assistant depends on. The platform lead wants the test and live environments walled off without making employees keep two logins.

Claude Enterprise handles this with a parent organization, which centralizes identity and can have many linked claude.ai and Claude Console organizations, such as one for production and one for staging.

| Shared across linked organizations | Kept by each organization |
| --- | --- |
| Identity, SSO, SCIM | Billing, members, projects, API keys |

The lead sets up separate production and staging organizations under the same parent and issues API keys in each. The parent itself carries no workloads and does not appear in Claude Console, which shows only the Claude Console organizations linked beneath it. The Compliance API can list the linked organizations with one key.